Scale and Reliability is the fourth step in the framework of the system-design skill, which belongs to Anthropic's Engineering plugin in the anthropics/knowledge-work-plugins repository on GitHub. The step lists four topics: load estimation, horizontal versus vertical scaling, failover and redundancy, and monitoring and alerting. It follows the Deep Dive step, and only Trade-off Analysis comes after it.